**Q: I'm new to equity research and I've got an enterprise value out of my discounted cash flow model. What does the initiating-coverage skill do to turn that into what shareholders own?**

It runs a short bridge from enterprise value to equity value. The Task 3 valuation workflow of the initiating-coverage skill, in Anthropic's financial-services repository, subtracts net debt (debt minus cash), adds non-operating assets, then subtracts minority interest and preferred stock. Its illustrative example looks like this:

```
Enterprise Value                 $5,069M
- Net Debt (Debt - Cash)         ($450M)
+ Non-operating Assets           $0M
- Minority Interest              $0M
- Preferred Stock                $0M
= Equity Value                   $4,619M
```

Non-operating assets are the only item added. In this example three of the four adjustments are zero, so net debt accounts for the whole difference.